For a code review system where Claude should make improvements itself, written suggestions are not enough; Claude needs to open the files and change them. A debugging assistant has the same need when a user reports, say, a syntax error in `primes.py` and wants it diagnosed and fixed. Both products fit the text editor tool, provided to Claude as `str_replace_based_edit_tool` in a Messages API request.